The Building Effective AI Agents guide from Anthropic lists three common hybrid patterns, that is, agent architectures that combine more than one basic pattern. The first is hierarchical systems with parallel processing, in which a supervisor delegates to specialists that coordinate parallel workflows. The second is sequential workflows with dynamic routing, in which intermediate results determine which agent type is invoked. The third is single agents with multi-agent escalation, in which edge cases trigger a multi-agent system.